Annika likes helpful error messages. When her document-search service refuses a call from Claude, it replies with a paragraph naming the problem and repeats the credential it received. For a credential that has just run out, it only warns and carries on.

Neither behavior suits a verifier of Claude Tag's identity token, the signed JWT that Claude presents to systems connected through Federated agent access. The token has to pass five checks: signature (ES256, against Anthropic's JWKS), issuer, audience, expiry (with up to 60 seconds of clock skew) and subject. If any single check fails, the service rejects the token.

The reply should be a generic 401 that doesn't echo the token. For her own troubleshooting, Annika can log the token's subject, which is the `sub` claim, together with the decision her gateway made, and never the token itself.